A freelance bookkeeper asks Claude to pull invoices from several supplier portals in her browser. Each task stalls at a sign-in screen, and she has been tempted to paste her passwords into the chat so that Claude can continue.

1Password for Claude is built for this case. It lets Claude finish browser tasks that require signing in by using the logins she already stores in 1Password. 1Password itself fills the credential directly on the page, so Claude never sees her password or any one-time code.

The feature is in beta for paid Claude plans (Pro, Max, Ultra, Team, Enterprise). It works with Claude Desktop on macOS and requires Claude in Chrome. Her 1Password account can be on an individual, family, or business plan. For Team and Enterprise plans the feature is off by default until an Owner enables it.